# Code review: setup cells for a Contextual Retrieval notebook (Python)

A teammate is following the Claude Cookbook guide "Enhancing RAG with contextual retrieval" (September 13, 2024), in which Claude generates a contextual description for each document chunk before the chunk is embedded. They plan to complete every stage, including BM25 search and reranking, and submitted these cells:

```
%pip install --upgrade anthropic voyageai pandas numpy
```

```python
import anthropic

client = anthropic.Anthropic()
# "claude-haiku-4-5" is typed out again in each later cell
```

**Comment 1: two libraries are missing.** `anthropic` talks to Claude and `voyageai` produces the embeddings, but reranking uses `cohere` and BM25 search uses `elasticsearch`. Use the full command:

```
%pip install --upgrade anthropic voyageai cohere elasticsearch pandas numpy
```

**Comment 2: the client line is fine.** Passing `api_key=os.getenv("ANTHROPIC_API_KEY")` to the Anthropic Python SDK client is the default and can be omitted. Confirm that `ANTHROPIC_API_KEY`, `VOYAGE_API_KEY` and `COHERE_API_KEY` are all set in the environment.

**Comment 3: define the model once.** The guide declares it up front so that switching is easy as new models are released:

```python
import anthropic

MODEL_NAME = "claude-haiku-4-5"
client = anthropic.Anthropic()
```

**Comment 4: plan for prompt caching before production.** It helps keep the costs of this retrieval method manageable, and it is what makes adding context to chunks (Contextual Embeddings) practical for production use. When the guide was published, prompt caching was available on Anthropic's first-party API and was announced as coming soon to AWS Bedrock and GCP Vertex.